**Q: Switched my app to `claude-sonnet-5-5` and some tool-use requests now come back with a 400. They all set `tool_choice`. Could that be the cause?**

It could, depending on which type those requests use. On Claude Sonnet 5.5, two `tool_choice` types return a 400 error: `any` and `tool`. Anthropic lists this among the API behaviors to know about for the model, so the error is expected rather than a fault in your account. Look through the failing requests for a `tool_choice` whose type is `any` or `tool`. A request that sends either type to Claude Sonnet 5.5 will keep getting the 400 until that setting is changed.